**Subagents in the Claude Agent SDK**

Subagents are supported by default in the Claude Agent SDK, and Anthropic's September 29, 2025 article gives two main reasons they are useful. The first is parallelization: multiple subagents can work on different tasks simultaneously. The second is context management: each subagent uses its own isolated context window and sends only relevant information, not its full context, back to the orchestrator. Anthropic says this makes them ideal for sifting through large amounts of information where most of it won't be useful.